`{ type: "ephemeral" }` is the value assigned to `cache_control` in both of the Claude API prompt caching patterns, so the value alone does not reveal which pattern a request uses. Position is the deciding factor. At the top level of a `client.messages.create` request in the TypeScript SDK it means automatic caching, and on a specific content block it means manual caching, where the developer has chosen the block.